**Outdated tools and rejected servers in a Claude Sonnet 5.6 migration**

When the API rejects one of your MCP servers during a move to Claude Sonnet 5.6, the remedy is a new name for that server. Messages API code that starts from Claude Sonnet 4 must also handle the context window stop reason and bring two tools up to date, the text editor tool and the code execution tool. From any starting model, an application still on an earlier computer use tool version has a replacement to adopt: the computer use toolset.